**Should an Agent Skill's file paths match the author's operating system?**

*I was going to keep one path style for Windows and another for everything else.*

One style is all you need: forward slashes, always, even on Windows. Unix-style paths work across all platforms, whereas Windows-style backslash paths cause errors on Unix systems. That is why backslashes are listed as an anti-pattern for Agent Skills, the `SKILL.md` instructions and bundled files that Claude uses for a task.

| Use | Avoid |
|---|---|
| `scripts/helper.py` | `scripts\helper.py` |
| `reference/guide.md` | `reference\guide.md` |

The rule covers paths to scripts and to reference files alike. If you drafted the Skill on a Windows machine, search its files for backslashes in paths and replace them.